**Comparing the fields of `joinMeeting` in `@zoom/meetingsdk-react-native`**

The React Native join-meeting example in the Zoom plugin, a partner-built Claude plugin kept in the anthropics/knowledge-work-plugins repository on GitHub, passes one object with four fields to `zoom.joinMeeting`. The example's notes do not treat those fields alike, and the differences come down to where a requirement originates.

| Field | Value in the example | What the plugin's notes say |
|---|---|---|
| `userName` | `'participant-name'` (placeholder) | Required by wrapper validation |
| `meetingNumber` | `'123456789'` (placeholder, a string) | Required by wrapper validation |
| `password` | `'meeting-password'` (placeholder) | Optional in the API shape, but may be mandatory by meeting settings |
| `userType` | `1` | No note on whether it is required |

Two separate kinds of requirement show up in this table. The first comes from the wrapper, the React Native package `@zoom/meetingsdk-react-native`, whose validation insists on a meeting number and a user name. According to the plugin, those two fields belong in the call regardless of which meeting is being joined.

The second kind comes from the meeting rather than from the code. The API shape, that is, the structure of the object that `joinMeeting` accepts, lets `password` be left out. A particular meeting's settings, however, may still make a password mandatory. An object without `password` can therefore fit the API shape while falling short of what that meeting demands.